When a briefing covers a company that isn't in the user's Common Room workspace, no lead scores, signals or activity history should appear for it, because the place Claude found it has none and Claude is told not to infer them. Fields such as `employees` or `technologies` are shown under a Prospector label, apart from Common Room data. These rules for handling Prospector come from the account-research skill in the Common Room plugin of Anthropic's knowledge-work-plugins repository.